**Decision record: resend failed requests while a simulation runs**

*Context.* Our Python agent starts 20-minute simulations through an async tool on the Claude Messages API. The application answers the call with `status: "running"`, runs the job itself and sends the result afterward. The code descends from the sample Python async tool loop, whose client is:

```python
client = anthropic.Anthropic(max_retries=10)
```

Those 10 retries normally span under a minute. They last longer if the API states how long to wait. An overload that outlasts them ends the loop and the simulation with it.

*Decision.* We catch overload errors and connection errors around the request. If at least one call is still running, we pause and send the request again, up to a fixed number of attempts. Both the delay and the limit are required.

*Objection.* A reviewer pointed out that a retry loop around the Anthropic SDK is generally advised against. That advice stands. This case is a recognized exception because the extra attempts keep running work alive. For that reason, the wrapper doesn't resend when no call is running.

*Out of scope.* A server tool is planned for the same agent. The sample loop has no cases for requests with server tools, and the programs in the tutorial "Build an async tool loop" have none either. Those cases must be added for server tools, the MCP connector or programmatic tool calling, and that work gets its own record.